**Log-reading exercise: five entries from a Linked billing service**

The service in this exercise manages customers under Linked billing in Claude Platform OAuth, a Beta Service. It calls the status check, `GET /v1/user_profiles/{id}`, and the unlink endpoint, `POST /v1/user_profiles/{id}/unlink`, as the app's operator service account. `oauth_app_id` carries the app's client ID. Explain each entry before reading the answer.

**Entry 1: status check, `400`.** Either the beta header was left off or `oauth_app_id` isn't shaped like a client ID.

**Entry 2: status check, `404`.** There is one explanation, which is that the user profile doesn't exist.

**Entry 3: unlink, `404`.** Here there are two explanations. The profile may not exist, or the request lacked `anthropic-beta: user-profiles-search-2026-08-30`. A missing beta header therefore appears as `400` on the status check and as `404` on unlink. A `400` from unlink points only at `oauth_app_id`, which is required there and must have the form of a client ID.

**Entry 4: both calls, `401`, just after a federation rule was edited.** The status means the same on both calls: the credential is missing, it is invalid, or its federation rule doesn't grant `workspace:developer`. Given the timing, look at the rule's scope first.

**Entry 5: status check, `503`, then a retry returns `connection_status` as `null`.** Retrying with backoff was the correct response to the `503`. The `null` should be recorded as unknown, as should a `connection_status` with an unrecognized `type`. If a response carries an unfamiliar `last_revoked_reason.type`, record that reason as `other`.